Where an HR team keeps its information determines which tool to connect to Claude. Employee records, time off, and reports come through the BambooHR connector. Headcount and people data needed for reporting come through Gusto. A policy library stored in SharePoint or OneDrive calls for the Microsoft 365 connector, while a handbook, addenda, and onboarding template stored in Drive call for the Google Drive connector. Each one lets Claude work in that tool with the user's own permissions.